# Lab exercise: fix four lines for the Claude API Java SDK v3

Java SDK v3 uses API version `2026-10-21`. A required field that can hold a single value is no longer an enum there. It is a `JsonValue` that the builder supplies, the way `TextBlockParam` already worked. Nearly all such fields are the `type` of classes in `com.anthropic.models.beta`, in the packages `agents`, `deploymentruns`, `deployments`, `dreams`, `environments`, `memorystores`, `sessions`, `userprofiles` and `vaults`.

Decide what each item from an older Managed Agents integration needs.

1. `.type(BetaManagedAgentsTextBlock.Type.TEXT)` in a text block builder
2. A union call `ofAlwaysAllow(type)`
3. `message.type().equals(BetaManagedAgentsAgentMessageEvent.Type.AGENT_MESSAGE)`
4. An enum set as the `type` of `BetaManagedAgentsBashToolConfigParams`

## Answers

**1.** Remove the call. Because `text` is the only required field left, the class also gains a factory method:

```java
BetaManagedAgentsTextBlock block = BetaManagedAgentsTextBlock.builder()
    .text("Hello Claude!")
    .build();

BetaManagedAgentsTextBlock same = BetaManagedAgentsTextBlock.of("Hello Claude!");
```

**2.** This overload took the enum and is gone. A class with no required field remaining also loses `of(type)`, so construct the policy with an empty builder:

```java
BetaManagedAgentsAlwaysAllowPolicy.builder().build()
```

**3.** `type()` was removed. Its replacement `_type()` returns a `com.anthropic.core.JsonValue`:

```java
if (message._type().equals(JsonValue.from("agent.message"))) {}
```

Code that distinguishes union variants through `is*()`, `as*()` or the visitor needs no edit.

**4.** Change nothing. That `type` is optional, and optional fields keep their enums in v3.